An HR business partner at a regional furniture retailer gets a message from a store manager: he wants to let a salesperson go on Friday. She wants a structured look at the risks before anyone acts.

The termination-review skill in the employment-legal (Employment Counsel) plugin, from Anthropic's GitHub repository anthropics/claude-for-legal, is built for that request. It covers high-risk flag detection, severance and release, and final pay timing by jurisdiction. She invokes it and either describes the termination or attaches the documentation:

```
/termination-review
```

The skill is also meant to be used when someone says "reviewing a termination", "can we fire this person" or "term review", or simply describes a termination scenario. Like every output of the plugin, the result is a draft for attorney review, not a legal conclusion.